Mythos entries for keep-tail compaction (a Claude Messages API beta: summary of older turns, then recent turns verbatim) break down by version.

- Claude Mythos 5.2: Claude API, Google Cloud (Google managed), Microsoft Foundry (hosted on Anthropic), Amazon Bedrock (bedrock-runtime).
- Claude Mythos 5.1: those four plus plain Amazon Bedrock.
- Claude Mythos 5: Claude API, Google Cloud (Google managed), Foundry (hosted on Anthropic), plain Amazon Bedrock.
- Claude Mythos Preview: Claude API only.

Claude Platform on AWS and Foundry (hosted on Azure) list no Mythos model.